**Q: What's in a full Account Overview from the Common Room plugin? I want to know what to expect before rolling it out to my reps.**

The account-research skill's template has eight parts:

- **Snapshot:** 2–3 sentences on what the company does, plan/stage and relationship status
- **Key Details:** employee count, industry, location, domain, revenue
- **CRM & Ownership:** owner, opp stage, ARR
- **Scores:** raw values or percentiles
- **Signal Highlights:** the 3–5 most important signals, with dates
- **Top Contacts:** the top 5, flagging new arrivals and anyone who left
- **RoomieAI Research:** the primary summary and names of the other research topics
- **Recommended Next Steps:** 2–3 specific, signal-backed actions

Any part for which Common Room returned no data is left out.